**Can agent changes go through pull requests like the rest of our infrastructure?** We use Claude Managed Agents from a C# backend. Right now the system prompt and the environment settings are buried in a setup class, and I'd love to see them as files in the repo.

They can, and files in the repo are the recommended way to manage them. Write the agent and environment definitions as files, keep them under version control, and sync them with the `ant apply` command. Anthropic recommends this over creating agents and environments from SDK code such as C#.

Agents persist, so your backend only has to reference one by ID when it calls the beta method `client.Beta.Sessions.Create`. If something forces you to create an agent or environment in code, do it during setup and store the IDs.